**Q: My teammate says that reading a vault with Anthropic's Terraform provider also gives you its readable name and any key-value labels attached to it, not just the ID. Is she right?**

She is. The `anthropic_beta_vault` data source in the Anthropic Terraform provider, which is in public beta, retrieves a vault that stores credentials for use by agents during sessions. Three of its read-only attributes describe the vault. `display_name` is a String with the vault's human-readable name. `metadata` is a Map of String that holds arbitrary key-value metadata attached to the vault. `id` is a String with the vault's unique identifier.

```hcl
data "anthropic_beta_vault" "example" {
  vault_id = var.vault_id
}

output "vault_name" {
  value = data.anthropic_beta_vault.example.display_name
}
```

The same pattern reads `metadata` or `id`.